Which companies contribute most to a fund's total value or TVPI (total value to paid-in capital), and which detract from it, is a question that the Chronograph GP plugin for Claude answers from Chronograph investment metrics. Per-company contributions are broken out, divided into realized vs. unrealized, and the top contributors and detractors are ranked. This work is done by `chronograph-tvpi-attribution-by-company`.